**Model-generated HTML and long PDFs both end up in our hill-climbing transcripts. How does the report present them? I don't want a wall of content I can't collapse.**

Both can be collapsed. In the full viewer of the `/claude-api hillclimb` eval report, an attachment with `"kind":"html"` appears in a sandboxed iframe that scrolls, and one with `"kind":"pdf"` opens in the browser's native viewer. Each has a Hide/Show toggle. Size matters as well: files under about 2 MB are inlined into `report.html`, and larger ones stay as download links. All of this applies to the full viewer only, because the lite report renders no attachments.